**What a local review in Claude Code counts toward**

Usage from a local bug review in Claude Code lands wherever the rest of your session's usage lands, either against your plan's usage or on your API billing. The reason is that the review executes in your own session. No particular plan is required to run it, since every plan supports it. The command these rules describe is `/code-review`, typed at the Claude Code prompt to have Claude look for bugs in your branch's changes.